An assessment of "warn" with the reason "credential_exposure" and a status of "completed" is one set of values that can accompany a Plugin version retrieved through Anthropic's Plugins API, which only Claude Enterprise organizations can use. Those values sit in the `assessment`, `reason` and `status` fields. In an example Get Plugin Version response, the object that groups the three is named `content_scan`.

```json
{
  "content_scan": {
    "status": "completed",
    "assessment": "warn",
    "reason": "credential_exposure"
  }
}
```